**`managedMcpServers[].oauth.authFlow` in Claude Desktop**

`managedMcpServers[].oauth.authFlow` is a subfield that Claude Desktop added in v1.25927.0 (2026-08-04). It lets a managed connector, meaning an MCP server entry in `managedMcpServers`, sign in through the operating system's Microsoft Entra account broker on Windows and macOS. As a result, Conditional Access policies that require a managed device no longer block the connector. Devices without a broker keep using browser sign-in.